**Q: How would I even notice if somebody else were using my Claude API key? Is there somewhere to look?**

There are two places, both in the Claude Console. Anthropic recommends monitoring your API keys closely by reviewing these pages on a regular basis:

- the Logs page, at platform.claude.com/logs
- the Usage page, at platform.claude.com/usage

Make the review a recurring habit, since someone who obtains your Claude API key can incur charges on your account. Looking over the logs and usage for your keys regularly is the monitoring practice that Anthropic suggests alongside keeping the key confidential.